The `validate-plugins` action in anthropics/claude-plugins-community splits its steps by scope. Step 11 (invariants) and step 20 (the CLI schema check) always run on the full marketplace file. Step 30 (external plugins), step 40 (local plugin folders) and step 41 (auxiliary JSON files) are diff-gated, meaning they cover only what changed, which keeps PR CI fast. The input `skip-external` disables step 30, and `skip-local-folders` disables steps 40 and 41. Both inputs default to `false`.